The `/goal` command in Claude Code can be used in three settings: in interactive sessions, with the `-p` flag, and over Remote Control. The command takes a completion condition, a statement such as all tests passing, and keeps Claude looping across turns until that statement is true. Anthropic's Claude changelog names all three settings in its entry for the command.